A terminal coding agent that Rafael maintains already opens local workflows by name. A user now pastes `skill://acme/billing/refunds/SKILL.md`, and Rafael starts writing a lookup to translate such addresses back into menu labels.

He can drop the lookup. The illustrative host sketch in SEP-2640, the Model Context Protocol (MCP) Skills Extension (created 2026-04-23, status Final), keys its loading tool, `read_skill`, by server and URI instead of by name. A skill URI supplied by the user, by server instructions or by another skill's `SKILL.md` instruction file is then exactly what the tool accepts, with no mapping to a display name the host may have qualified after a collision.

Rafael should extend his existing name-keyed tool to accept `server` and `uri`, not add a parallel tool. For filesystem skills he may reserve a `server` value for the local origin and pass the `SKILL.md` path as `uri`.